**Confirming that skill files are where the Claude Agent SDK expects them**

If the Claude Agent SDK fails to find a skill, one thing to rule out is a misplaced file. Each skill must be a directory containing a `SKILL.md` file, commonly saved under `.claude/skills/` for a single project or under `~/.claude/skills/` for personal use across projects. A shell listing shows whether the files match that layout. For personal skills:

```bash
ls ~/.claude/skills/*/SKILL.md
```

For project skills, the matching command is:

```bash
ls .claude/skills/*/SKILL.md
```